`ant auth login --no-browser` is the variant of the `ant` CLI's one-command sign-in for remote hosts and other environments that lack a local browser. Plain `ant auth login` opens a browser-based OAuth flow against the Claude Console. With the flag added, the CLI prints the authorize URL, and you finish by pasting the returned code back into the terminal.

```bash
ant auth login

# On a remote host without a browser:
ant auth login --no-browser
```